**How do I let Claude edit files, and can I cap how much it gets back when it views one?**

Declare the Claude API's text editor tool, which Anthropic defines and your application executes:

```json
{"type": "text_editor_20250728", "name": "str_replace_based_edit_tool"}
```

The optional field `max_characters` caps the output of `view`, the command that returns file contents or a directory listing. The value below is only an example:

```json
{"type": "text_editor_20250728", "name": "str_replace_based_edit_tool", "max_characters": 10000}
```

Java developers get a typed builder, `ToolTextEditor20250728`, in `com.anthropic.models.messages`. The other statically typed SDKs follow the same naming pattern. Do not add an `input_schema`, because the model already has this tool's schema built in.